**Q: `claude update` does nothing on our machines since late November 2026. We're on Claude for Government. I thought the update block left the CLI alone?**

It covers the CLI now in some organizations. A breaking change in release 2026.11.24.1 extended **Block automatic updates** to the Claude Code command-line tool, in organizations whose **Config** page has a **Claude Code** section. Where the setting is on, both of these commands install nothing:

```
claude update
claude install
```

To confirm that this is your case, have an administrator check that the **Config** page has the **Claude Code** section and that **Block automatic updates** is on. If so, distribute new versions of Claude Code with a package manager instead.